Claude Platform on AWS serves Retrieve a Telemetry Destination at `aws-external-anthropic.$AWS_REGION.api.aws`, with requests signed using AWS SigV4. The curl example supplies the access key pair through `--user`, the session token in `x-amz-security-token`, and the workspace in `anthropic-workspace-id`. It returns the configuration, state, and latest delivery results of the OpenTelemetry destination named by `$DESTINATION_ID`.

```bash
curl https://aws-external-anthropic.$AWS_REGION.api.aws/v1/organizations/telemetry_destinations/$DESTINATION_ID \
    -H 'anthropic-version: 2026-10-21' \
    --aws-sigv4 "aws:amz:$AWS_REGION:aws-external-anthropic" \
    --user "$AWS_ACCESS_KEY_ID:$AWS_SECRET_ACCESS_KEY" \
    -H "x-amz-security-token: $AWS_SESSION_TOKEN" \
    -H "anthropic-workspace-id: $ANTHROPIC_AWS_WORKSPACE_ID"
```